Before signing off on a plan to encrypt his company's Claude data with a key from its own cloud account, the operations director of a furniture manufacturer raises one question: once the key is connected, can the company take it back?

Yes. A Claude Enterprise organization that uses customer-managed encryption keys (CMEK) can revoke its key. CMEK is the feature that lets eligible Claude Enterprise organizations encrypt certain new Claude data at rest, such as chats, projects, and files, with a key in their own cloud account instead of a key Anthropic manages. What a revocation actually covers is explained in the CMEK docs, so the director should read those docs to learn its scope before the company relies on revoking the key.